A session, in the Code tab of Claude Desktop, is one conversation with Claude Code together with its own chat history. Sessions are listed in the sidebar, and several of them can run in parallel. A session can run in one of several places: on your own machine, in the cloud, or over SSH.